The issuer behind an organization's `org:admin` federation rule is off limits for updates by OAuth callers of the Claude Admin API. In Workload Identity Federation, an issuer is the registered OIDC provider, and a rule binds it to a service account. The limit is broader than admin rules: backing a rule with any `oauth_scope` besides `workspace:developer` or `workspace:inference` has the same effect. Where an update is allowed, it is sent as `POST`, and a read as `GET`, to `/v1/organizations/federation_issuers/{issuer_id}`.